**Q: My understanding is that finishing the full problem selection workflow in Anthropic's bio-research plugin leaves you with one core document per skill. Correct?**

Yes. The final deliverable package of Skill 9, the scientific-problem-selection meta-framework that orchestrates Skills 1-8, has eight core documents in an organized folder:

1. `01_Problem_Ideation.pdf` (2 pages)
2. `02_Risk_Assessment.pdf` (2 pages)
3. `03_Impact_Assessment.pdf` (2 pages)
4. `04_Parameter_Strategy.pdf` (2 pages)
5. `05_Decision_Tree.pdf` (1-2 pages)
6. `06_Adversity_Playbook.pdf` (2-3 pages)
7. `07_Problem_Inversion.pdf` (1-2 pages)
8. `08_Integrated_Plan.pdf` (4-6 pages)

Each file's number matches the skill that produces it. The package as a whole comes to about 20-25 pages of documentation plus supporting materials.